**One Java codebase, several platforms, web search on all of them**

Q: We call Claude directly, through Vertex, and through a Foundry deployment hosted on Azure. Can every path share a single web search tool class?

A: The right class depends on the model and the platform. In the Claude API Java SDK, `WebSearchTool20260318` is the web search variant with dynamic filtering, meant for Claude 4.6 and later models, including Fable and Mythos. Your Vertex path and your Azure-hosted Foundry deployment should use `WebSearchTool20250305`, and so should any request to a model older than Claude 4.6. Web search is a non-beta feature on `client.messages()`, and `WebSearchTool20260318` is imported from `com.anthropic.models.messages`.